**Questions from employees about the Claude Enterprise seat change**

**What is happening to my Standard or Premium seat?**
Anthropic is retiring those two seat types for Claude Enterprise. Each becomes a single type of seat, called Claude Enterprise, with usage billed at API sticker price. Anthropic carries out the move manually, so your admin does not have to start it.

**Can I keep working during the switch?**
Plan for an interruption. There is a disruption at the time of transition, and you may be unable to access Claude while Anthropic migrates the organization to the new consumption model.

**Is there anything I have to do afterward?**
Yes. Once the migration is complete, log out and log back in. This refreshes the experience and ensures that legacy settings are not cached. The step applies to every employee, including the Primary Owner and Owners as well as Users.

**Will my work disappear?**
No. Conversations, projects, memories and uploaded files are all preserved through the migration.

**I have a Claude Code session running. Does it change?**
The migration does not change active Claude Code sessions.

**What will look different in Claude.ai?**
The seat type label in your profile may read "Claude Enterprise" where it used to say "Standard" or "Premium". Apart from that label, the disruption during the transition and the required logout and login, there are no other visible changes to the Claude.ai experience.